A workload that already has an identity from SPIRE, or from a commercial product conforming to the same standard, can use it to authenticate to the Claude API. The condition on the issuer is that it produces OIDC-compatible JWT-SVIDs, which are signed JSON Web Tokens that name the workload. The standard these issuers follow is SPIFFE, the CNCF's workload identity standard, for which SPIRE serves as the open-source reference implementation. The Anthropic feature that accepts these tokens is Workload Identity Federation (WIF).